**Reading what the search returns**

Devraj, a data analyst, is following the Python BM25 example in the Claude Academy course "Building with the Claude API". BM25 is a lexical search algorithm that matches exact terms. He treats each result as plain text, and his printout is not the list of passages that he expected.

In that example, `store.search` on a `BM25Index` returns pairs made of a document and a distance. The loop unpacks both, and the text is read through `doc["content"]`, the same key used when the chunk was added:

```python
store = BM25Index()
for chunk in chunks:
    store.add_document({"content": chunk})

results = store.search("What happened with INC-2023-Q4-011?", 3)

for doc, distance in results:
    print(distance, "\n", doc["content"][:200], "\n----\n")
```

This prints each distance, followed by the first 200 characters of the matching chunk and a divider line.